**`platform_workspace_member_added`**

`platform_workspace_member_added` (object `PlatformWorkspaceMemberAdded`) is the Claude Compliance API activity that records a member being added to a workspace. Returned by `GET /v1/compliance/activities`, it carries `user_id`, the tagged ID of the added member, and `workspace_id`. Its optional `source` field equals `claude_code_sign_in` when the member was added automatically because they signed in to Claude Code, and it is absent otherwise. The schema for `source` also lists `unspecified` and null.